`mcpPersistentAlwaysAllowEnabled` gained an effect on Claude Desktop's built-in browser in v6.28899.2, dated 2026-11-19. In third-party (3P) deployments that set the key to `false`, Claude asked again before it read a saved private-network site or acted on one in the built-in browser. Having the site saved no longer skipped that question under this setting.